Approval from the developer has to come before an eval is run against the Claude API to measure current cost per task. The run is billed like any other API traffic, so the developer first sees an expected cost based on token estimates and live pricing. Once approved, the eval executes and its token counts are totaled per task rather than per request. This is the paid baseline run, the option a cost-optimization pass turns to when no free historical data can provide the baseline.